Before planning a document feature for an insurance broker's portal, Kwame wants to know which ready-made file-building abilities Anthropic offers on the Claude API. So far he keeps a list in a comment, copied from chat messages.

Those abilities are Anthropic-managed Skills, pre-built packages of instructions, code and resources, and the API can list them. The Claude Cookbook Skills tutorial of October 14, 2025 does so in the Anthropic Python SDK, using a client that sends the required skills beta header:

```python
from anthropic import Anthropic

client_with_skills_beta = Anthropic(
    api_key=API_KEY, default_headers={"anthropic-beta": "skills-2025-10-02"}
)
skills_response = client_with_skills_beta.beta.skills.list(source="anthropic")
for skill in skills_response.data:
    print(skill.id, skill.display_title, skill.latest_version, skill.created_at)
```

`API_KEY` holds his Anthropic key. Each entry in `data` exposes `id`, `display_title`, `latest_version` and `created_at`, enough for Kwame to replace his hand-kept list.